Turning on program access is the step that follows linking for the Cyber Verification Program. It applies when the linked account is an AWS account or a Google Cloud project. Completing the link in Anthropic's Verification Portal, up to the point where the account's status reads **Linked**, doesn't finish the job for this program. You still have to turn on program access for that linked account.